**Tracing a subagent message to the tool call that launched it**

When a subagent was started by an `Agent` or `Skill` tool call, its messages in a past transcript record that call's `tool_use_id`. The TypeScript Agent SDK exposes the ID as `parent_tool_use_id` on each `SessionMessage` from `getSessionMessages()`. A `null` there has two possible meanings: the message belongs to the main session, or it comes from an older session. This filter keeps the messages that carry the link:

```typescript
import { getSessionMessages } from "@anthropic-ai/claude-agent-sdk";

async function linked(sessionId: string) {
  const messages = await getSessionMessages(sessionId);
  return messages.filter((msg) => msg.parent_tool_use_id !== null);
}
```